Imagine updating a tool definition for Claude Opus 5.6 while hundreds of Messages API chats are midway through. For those running chats, the change might require you to drop the blocks that fail, so the recommended place for it is conversations that begin after the update. The same caution covers an edited system prompt. In code, the two fields to watch are `tools` (`Tools` in C# and Go) and `system` (`system_` in Ruby, `System` in C# and Go).